The Salesforce licenses that are held decide which prebuilt skills can be used, and the permissions a person already has in Salesforce bound what gets done on their behalf from Claude. Both limits apply to the Salesforce in Claude plugin, whose marketplace listing states that "Everything works within your existing Salesforce permissions."